**Q: I'm new to Claude Cowork. If it's running in a remote session, I assume the agent can't just connect to any site on the internet. Is that right?**

Yes, that's right. In Claude Cowork's remote sessions, the agent loop runs in an isolated, temporary sandbox on Anthropic-managed infrastructure, and every piece of traffic leaving that sandbox goes through a mandatory proxy. The sandbox can neither reconfigure the proxy nor get around it, and only destinations on the allowlist can be reached. This control is called egress allowlisting, and Claude Managed Agents includes the same feature. Anthropic's Deputy CISO Jason Clinton describes it in his CISO's guide to agentic AI as the strongest control against prompt injection, since a compromised agent has no attacker-controlled destination to send data to.